Priya manages the front office of a family auto repair shop. While going through the week's timesheet, she finds a shift with a start time and no end time, and she needs to know how that shift will be treated in the pay figures.

For a clock-in with no clock-out, the payroll-prep skill in Anthropic's Small Business plugin gives Claude three instructions: report the hours as unknown, leave that shift out of the employee's gross pay entirely, and ask the owner what the person actually worked. The skill's model response reads:

```
Marcus, Thursday 3/12: clocked in 6:40 AM, no clock-out.
Hours unknown — his gross below excludes that shift entirely.
What did he actually work?
```

The skill's reason is that an estimated punch would yield a normal-looking paycheck that nobody checks, hiding either unpaid work or an overpayment.